**A nightly job that keeps getting turned away**

Each night, Sam's script has Claude Code update hundreds of translation files, with many subagents working at once. Partway through, requests fail with `API Error: Request rejected (429)`. Sam has been adding longer and longer pauses to the script.

The error means the API provider, gateway, or proxy is limiting requests. Sam can work on either the limit or the load.

For the limit, he checks his provider console for the active limits and requests a higher tier if needed.

For the load, he reduces concurrency. That means not running many parallel subagents, or switching to a smaller model with `/model` for high-volume scripted runs.

It's also worth running `/status` to confirm the active credential, since a stray `ANTHROPIC_API_KEY` can send requests through a low-tier key instead of a subscription.